**Decision guide: which endpoint to use for MCP tunnel certificates**

A team working with MCP tunnels on Claude Platform may come across Get Tunnel Certificate, the beta Admin API endpoint at `/v1/organizations/tunnels/{tunnel_id}/certificates/{certificate_id}`. It fetches one certificate registered on a tunnel, selected by ID. Whether to call it depends on whether the integration already exists.

*If you are building something new,* skip this endpoint. It is deprecated, and `/v1/tunnels` on the Claude API has taken its place. A new integration should send the header `anthropic-beta: mcp-tunnels-2026-06-22` and authenticate with a WIF token. A scope is the permission the token carries, and here it needs to be `workspace:manage_tunnels`.

*If you already have working code* that calls the Admin API endpoint, it does not break immediately. It keeps working with the older `mcp-tunnels-2026-05-19` beta header and the `org:manage_tunnels` scope. That support lasts only for the migration window, after which the endpoint will be removed, so plan the move to `/v1/tunnels` rather than extending the old code.

| | New integration | Existing integration |
|---|---|---|
| API | Claude API | Admin API (deprecated endpoint) |
| Path prefix | `/v1/tunnels` | `/v1/organizations/tunnels` |
| `anthropic-beta` value | `mcp-tunnels-2026-06-22` | `mcp-tunnels-2026-05-19` |
| Scope | `workspace:manage_tunnels` | `org:manage_tunnels` |
| Outlook | The replacement | Removed after the migration window |

A migration therefore changes three things: the path, the beta header value and the scope.